Extended thinking and cache pre-warming are incompatible on Claude Platform. Extended thinking, a deprecated Messages API mode for earlier models such as Claude Opus 4.5, attaches a thinking budget to the request through `budget_tokens`. A request whose `max_tokens` is set to 0 can't have such a budget, and that restriction is the reason pre-warming doesn't work with this mode.